**Q: My training code is hand-written PyTorch, no Lightning and no Hugging Face Trainer. I figured Claude's NVIDIA FLARE plugin only converts code built on those frameworks. Am I out of luck?**

You aren't, because the plugin has a skill for this case. The NVIDIA FLARE plugin in the Claude marketplace includes `nvflare-convert-pytorch`, which converts existing plain or manual PyTorch training code into an NVIDIA FLARE (NVFLARE) federated job. According to its description, the conversion uses Client API model exchange, local validation, and job export. It sits alongside the plugin's two framework-specific conversion skills: `nvflare-convert-lightning` for PyTorch Lightning code, and `nvflare-convert-huggingface` for Hugging Face Transformers Trainer or TRL SFTTrainer code.